**Block types in a web search tool response**

A Claude API response in which Claude used the built-in web search tool contains several types of blocks:

- Text blocks carry Claude's explanation of what it is doing.
- `ServerToolUseBlock` shows the exact search query.
- `WebSearchToolResultBlock` contains the search results.
- `WebSearchResultBlock` is one individual result, with a title and a URL.
- Citation blocks hold text that supports Claude's statements.

Together they show what Claude searched for and which sources it found.